**Testing a configurable Claude Code mod with chosen values**

An internal-tools developer ships a Claude Code mod, plugin code whose hooks handle events, that colleagues can configure. Its manifest declares two values in `userConfig`: `units` and `city`. To test the imperial setting, she considered keeping a second copy of the manifest with different defaults.

The `options` field of `test()` in `claude-code/testing` makes the copy unnecessary. It sets the `userConfig` values for the mod under test, and the mod's `register(on, options)` function receives them:

```typescript
test('uses imperial units', { options: { units: 'imperial' } }, async ($, on) => {
  const answer = await $.command.run({ command: 'units', args: '' })
  expect(answer.text).toBe('imperial')
})
```

She lists only the value she wants to change. Because the test omits `city`, `register` gets the manifest's default for it alongside `units: 'imperial'`.